**I've got a PDF that's only eight pages but weighs more than 20 MB. Will Claude Desktop handle it? We're on our organization's own model server, if that matters.**

It matters, and your file fits the case that Claude Code 2.1.359 (January 5, 2027) improved. For PDFs over 20 MB with up to 10 pages, in Claude Desktop (its chats included) used with an organization's own model provider or server, Claude began seeing the pages at the first read and also receiving their text. An eight-page file above 20 MB therefore gives Claude both the pages and the text. The improvement was limited to PDFs of up to 10 pages, so a longer file falls outside it.